Moving a Pulumi provider to a newer version has two parts: making the upgrade, which can mean editing a file such as `package.json`, `requirements.txt` or `pyproject.toml`, and reconciling the resulting diff. One skill in the Pulumi plugin for Claude covers both parts, for any Pulumi provider. When users ask to update or upgrade a provider, the skill to use is `provider-upgrade`.